# Decision guide: reducing time at the keyboard in Claude Code

Four Claude Code features from March 2026 changed who starts a turn, who answers a prompt and what a prompt offers. The right one depends on which interaction is the obstacle.

**A script makes the call.** Use `--bare` with `-p`. Added in 2.1.81 (March 20, 2026), the flag skipped hooks, LSP, plugin sync and skill directory walks. It does not fit a run that depends on auto-memory, which it fully disabled. It also does not fit a login through OAuth or the keychain, because both were disabled and the run required `ANTHROPIC_API_KEY` or an `apiKeyHelper` via `--settings`.

**You are away but want to approve tools.** Use `--channels`, which arrived in 2.1.80 (March 19, 2026) as a research preview that let MCP servers push messages into a session. Version 2.1.81 added permission relay, so tool approval prompts could be forwarded to your phone. Only channel servers that declared the permission capability could do this. From 2.1.83 (March 25, 2026), `AskUserQuestion` and the plan-mode tools were disabled while `--channels` was active.

**An agent always begins the same way.** Declare `initialPrompt` in the agent's frontmatter. Version 2.1.83 used it to auto-submit the first turn.

**You work in plan mode at the terminal.** Version 2.1.81 hid the "clear context" option by default. Anyone who wanted the choice back could set `"showClearContextOnPlanAccept": true`.

A plan-driven workflow and `--channels` conflicted after 2.1.83, since the plan-mode tools were off in channel sessions.